The `retrieve` method for Claude Tag Bundle credentials in the Claude Tag API (beta, Claude Enterprise only) reads one credential, and it belongs before every secret rotation. Check the hosts and settings that it returns, including any token endpoint. They will apply to the new secret, and another person might have edited them. With the Anthropic Python SDK:

```python
client = anthropic.Anthropic()

credential = client.beta.organization.claude_tag.bundles.credentials.retrieve(
    "apc_01SvpyRQK3nN6eH9uhRA7n1q",
    bundle_id="capp_011CZkZjLP1cWxj5EtMmdgbq",
)
```